A data engineer has just edited two pipeline scripts and added a new configuration file in Claude Code. Before committing, she wants a single step that checks this work for security problems, corrects what it finds and confirms the result.

The Aikido Security plugin for Claude Code provides that step as a command:

```
/aikido:scan
```

The command does three things. It scans modified or new files for security issues, it applies fixes, and it re-scans until the code is clean. Her edited scripts count as modified files and her configuration file counts as new, so all three are in scope. The plugin handles up to 50 files per request and repeats the fix-and-re-scan cycle up to three times. She must first have configured her Aikido API key with `/aikido:setup`.